**`/legal-response` and draft emails**

The `/legal-response` skill, part of Anthropic's Legal Productivity Plugin, tells Claude to offer to create a draft email containing the reply it has generated. The offer is conditional on an email connection. In the skill's words: "If connected to email via MCP, offer to create a draft email with the response". What Claude offers is a draft, and the same skill has it present every response for the user's review before suggesting that it be sent.